At a software company, AI use so far amounts to developers writing code. The head of planning is drafting a multi-year roadmap and wonders whether to expect other departments to follow.

Anthropic's 2025 Economic Index found a geographic pattern that bears on this. High-adoption regions showed diverse AI applications across education, science and business operations, while lower-adoption countries concentrated over 50% of their usage on coding alone. The 2026 State of AI Agents Report concludes that geographic maturity predicts usage diversity. It adds that organizations tend to diversify beyond their initial use cases as their AI adoption matures, and it calls this worth planning for. On that reading, the roadmap has reason to leave room for uses beyond engineering.